# Design note: two sources of Claude Code plugins

Claude Code receives plugins by two separate routes, marketplaces and the claude.ai account.

**Marketplaces.** A marketplace is a plugin catalog that Claude Code must know about before anything can be installed from it. Adding one is a one-time step, needed only for plugins outside Anthropic's official marketplace. Afterwards its plugins are listed on the **Discover** tab of `/plugin`. They install with `/plugin install <plugin>@<marketplace>` in a session or `claude plugin install <plugin>@<marketplace>` in the shell, using the marketplace's registered name.

Installs for one person are recorded in files on the machine. User scope covers every project on that machine and writes to `enabledPlugins` in `~/.claude/settings.json`. Local scope covers the current repository only and writes to `.claude/settings.local.json`.

**The claude.ai account.** Two groups of plugins arrive this way: those you turn on for your account, and those your organization turns on for its members. A terminal session signed in with that account syncs them in the background every time Claude Code starts, and a Cowork session downloads them as it begins. They show up in `/plugin`, and `claude plugin list` identifies each as `<name>@synced`. Turning one off at your own scope is allowed, except when your organization requires that plugin.

**Direction of flow.** Sync runs from the account to Claude Code only. A plugin installed with `/plugin` or `claude plugin install` stays on the machine where it was installed. A developer who installs `commit-commands` at user scope on a laptop has it in every project on that laptop, but the claude.ai account's plugins are unchanged.